Customers of Sentry wanted the monitoring platform's debugging capabilities connected to Claude's coding strengths in one experience. Many of those customers already worked with Claude Code, locally and in cloud-based development. When Sentry set out to have its AI debugging agent Seer fix bugs as well as diagnose them, this demand was one of its reasons for building on Claude Managed Agents.